`design-mcp-workflow`, a skill in the partner-built Zoom plugin for Claude (anthropics/knowledge-work-plugins on GitHub), gives three routing rules in steps 2 through 4 of its workflow. MCP-only tasks go to `zoom-mcp`. Hybrid tasks go to both `zoom-mcp` and `rest-api`. If Whiteboard is central to the task, the route is `zoom-mcp/whiteboard`. Claude applies these rules after step 1, which decides whether the problem is agentic tooling, deterministic automation, or both.